**I broke out of a tool runner to skip a tool call I didn't want executed. Then I made a new runner to resume the turn, and the skipped call ran anyway. Bug?**

That is expected behavior on Anthropic Go SDK message threads (beta). A tool runner from `thread.NewToolRunner(tools)` that resumes a turn also runs the turn's earlier tool calls, even ones an earlier runner stopped at with `break`. Those earlier calls are not in the message the runner returns, so they are easy to miss.

To decide which calls run, skip the runner for that turn. Finish the turn with `Send` instead (a `Send` with no messages resumes it, given the `resumption-2026-10-08` beta and `Resumption` enabled), then answer the turn's tool calls in `thread.Messages()` yourself.